Data filtering, a pattern in the Claude API's programmatic tool calling, trims a tool's output in code before anything reaches the model's context window. Programmatic tool calling means Claude calls your tools from a script in a code execution container, using `code_execution_20260120` or later. This Python example fetches a log and keeps the lines that contain "ERROR":

```python
server_id = "srv-01"
log_text = await fetch_logs({"server_id": server_id})
errors = [line for line in log_text.splitlines() if "ERROR" in line]
print(f"Found {len(errors)} errors")
for error in errors[-10:]:  # Only return last 10 errors
    print(error)
```

It prints the error count and the last 10 errors, nothing more.